**I've built proxies before, and I normally just copy the `Authorization` header to the upstream service. Same approach for a gateway serving self-hosted Claude Managed Agents?**

Not here. If your MCP gateway receives agent identity tokens, which are the signed JWTs that name each agent, it should never pass one on to the tools behind it. The gateway validates the token, applies its access rule for the `agent_id` claim, and then calls each tool with its own credential.

The danger in forwarding is that anyone holding the token can act as the agent at the token's audience until it expires. The rule holds wherever the token arrives, whether as `Authorization: Bearer <token>` or in the `Agent-Identity-Token` header.